**The video entry among the Zoom Contact Center iOS SDK's key methods**

Video gets a single entry among the key methods of the Zoom Contact Center iOS SDK in the iOS reference map, a file in the contact-center skill of the partner-built Zoom plugin for Claude in Anthropic's knowledge-work-plugins repository. By comparison, the map names six interface methods and four service lifecycle methods. The one method under its "Video" label is `handleRejoinVideoOpenURL:item:videoDelegate:complete:`.

```
handleRejoinVideoOpenURL:item:videoDelegate:complete:
```